**Q: Just cloned a sample repo with an agent I'd like to try. Handing the whole folder to `ant apply` seems quickest. Any reason not to?**

Yes: you could apply files that you never read. Given `.` or a directory, the Anthropic CLI's `ant apply` (`ant` 2.18.0 or later) walks it to any depth and applies everything that looks like a Claude Managed Agents resource. Other tools use the same names, including conda with `environment.yml`, Kubernetes with `deployments/` folders, and Claude Code plugins, so unrelated files can be swept in.

Name the specific files that you want and preview them:

```sh
ant apply --dry-run -v agents/summarizer.md environments/cloud.yaml
```

Pass a directory only when the whole tree is what you intend to apply.